**The Ankra Plugin for Claude: Structure and Scope**

Ankra is a plugin in the Claude marketplace whose stated purpose is to build, ship and operate Kubernetes with Ankra. It has three kinds of parts: a connector, a set of agent skills and a set of slash commands.

The connector carries the same name as the plugin, Ankra. It connects to platform.ankra.app and links Claude to the Ankra MCP server, which is hosted.

Agent skills form the second part. Each skill has a name beginning with `ankra-` and addresses one area of work. Together they span clusters, stacks and Helm addons, GitOps, CI/CD, secrets, observability, security and troubleshooting.

Slash commands, the third part, are named with a leading slash and each carries out a defined job. The marketplace listing highlights three such jobs: standing up a cluster, shipping a service and triaging a failure. The first of these belongs to `/ankra-new-cluster`, which creates a new Ankra cluster and covers seven matters along the way: the provider, the region, the instance family, GitOps, ingress, DNS and TLS.

The listing also includes a disclosure about where work goes. Some of the plugin's tools hand work to Ankra AI, a model service that Ankra AB runs through OpenRouter and Groq. This applies to some tools and not to all of them, and the listing directs readers to the plugin's README to learn which ones are involved.